**Decision guide: choosing a skill in Microsoft Clarity Skills - Automations.app**

Microsoft Clarity Skills - Automations.app is a Claude marketplace plugin with 14 skills for Microsoft Clarity website behavior data. A first check is whether the question falls within its topics. By the listing's account, the skills address experiments, reporting, funnel diagnosis, GA4 comparison, CRO (conversion optimization), privacy, accessibility, mobile UX, rage and dead clicks, segmentation, session-review planning, and aggregate click and scroll heatmaps. Three of those topics are matched below to the skill that handles them.

**When the question is which conversion idea to tackle first,** choose `clarity-cro-prioritization`. Its input is aggregate behavioral clues from Clarity, and its result is an evidence-ranked conversion optimization backlog.

**When GA4 numbers and Clarity numbers need to be set side by side,** choose `clarity-ga4-comparison`. The skill works on GA4 aggregates and Clarity aggregates that are separate and sanitized. While comparing them, it avoids conflating four things: sessions, attribution, coverage and conversion metrics.

**When visitor behavior hints at an accessibility problem,** choose `clarity-accessibility`. It converts behavior signals into hypotheses for an accessibility review. Keep its limit in view: the skill distinguishes analytics clues from direct accessibility testing, so what it produces is a hypothesis to review and not a test result.